A regional bank's small business adviser keeps meeting owners who say they like the idea of AI but stall after trying it once. She wants a name for whatever is holding them back, since it doesn't seem to be resistance.

Lina Ochman, Anthropic's Head of U.S. SMB, gave it one in her September 10, 2026 article "What 1,000 small business owners taught us about AI." She called it AI fluency, which she defined as the ability to understand and use AI well. She wrote that the Claude SMB Tour, a series of free, half-day workshops Anthropic ran in ten U.S. cities, opened her eyes to AI fluency as a barrier to adoption. It stood alongside data security, which had been the most-cited barrier in Anthropic's pre-launch survey. The adviser can therefore ask owners whether their teams know how and when to use the tools they already have.